Work that Claude does in Slack channels through Claude Tag is paid from the organization's usage balance. An organization with no usage credits can load some during setup at `claude.ai/admin-settings/claude-tag`, provided it also pays by card in US dollars and has a Team or self-serve Enterprise plan. Typing an amount and clicking **Buy now** bills the payment method already saved. An Owner who prefers to pay later clicks **Skip** and purchases at `claude.ai/admin-settings/usage` before people begin tagging Claude. This part of setup is the **Buy usage credits** step, and organizations outside those conditions don't see it.